**Nervous newbie here. If I run a dream on my memory store with the Claude API, is it going to overwrite what's in there?**

Not unless you ask it to. A dream, the asynchronous job in the Claude Dreams API that reads a memory store and past sessions and produces a reorganized version, writes its result to a new memory store by default. Your input memory store stays unchanged in that case. Writing into the original happens when `output_behavior` is set to `update_existing`: the dream then puts its result into the input memory store instead of a new one. To see where a given dream's result went, fetch it with `GET /v1/dreams/{dream_id}` and look at `output_behavior` and `outputs`. The Dreams API is in research preview, so these shapes may change.